**Replacing gut-feel review with a judged verdict**

Priya maintains a help bot for a furniture retailer and checks its answers by skimming them over coffee. She wants a repeatable score. The Claude Cookbook guide on Retrieval Augmented Generation (RAG, which lets Claude answer from a team's own knowledge base), published July 2, 2024, shows a pattern that fits. Its end-to-end evaluation has a judge model compare each Generated Answer with a reference Correct Answer. The recorded run used Claude 3.5 Sonnet as the judge and Claude 3 Haiku for generation.

Each verdict pairs an explanation with a true or false value, wrapped in `<content>` tags:

```
<content>
<explanation>The Generated Answer is correct. ...</explanation>
<is_correct>true</is_correct>
</content>
```

Priya can count the `<is_correct>` values to get accuracy, then read the `<explanation>` text on the failures to learn what went wrong.